**Reading a reply of `C` that stopped at `max_tokens`**

A Messages API response whose whole text is `C` and whose `stop_reason` is `max_tokens` is the intended result of one multiple-choice pattern. The request capped output at one token with `max_tokens` set to `1`, and its last message broke off right where the option's letter belongs. Claude therefore produced the letter before anything else. Raise the cap if the answer needs more room. The pattern is a prefill, run on `claude-opus-4-5-20251101`, a model that is deprecated on Anthropic-operated platforms. The final entry in `messages` was:

```json
{"role": "assistant", "content": "The answer is ("}
```